**Self-hosted Agent Proxy and request origin in Claude Tag**

A self-hosted Agent Proxy changes where Claude Tag's requests come from. When sessions run behind it, the requests that the proxy forwards originate from the organization's own network rather than from Anthropic's. The change is not total: certain requests continue to come from Anthropic's network, and GitHub traffic that the proxy relays is one example. A team writing allowlist rules for such sessions should check the origin of each kind of request.